**Code review: a streaming weather agent on the Claude TypeScript tool runner**

The submitted change uses the beta tool runner, the SDK helper that loops over Claude's tool calls and executes them. Its tools set `eager_input_streaming: true`, which streams tool input as it is generated.

```typescript
const runner = client.beta.messages.toolRunner({
  model: "claude-opus-5-6",
  max_tokens: 64000,
  tools: [getWeather, getForecast],
  messages: [{ role: "user", content: "What's the weather in Paris?" }],
  stream: true,
});

for await (const messageStream of runner) {
  await messageStream.finalMessage();
}
```

**Comment 1: approved.** `getWeather` is built with `betaZodTool`, so the runner checks each input against the Zod schema before calling `run`. Missing or mistyped fields that slipped past the tolerant parser are caught there.

**Comment 2: change needed.** `getForecast` is a `betaTool()` JSON-Schema tool, and the runner performs no runtime validation for that kind. Add input checks inside its `run` function.

**Comment 3: change needed.** The result of `finalMessage()` is discarded. Keep it and inspect `stop_reason`. If the turn holds a tool call and the reason is neither `tool_use` nor `pause_turn`, stop. Zod is no safeguard here, since a cut-off input may still satisfy the schema, and `@anthropic-ai/sdk` releases before 0.121.0 execute that turn's tools regardless.

**Comment 4: change needed.** Stop on `refusal` and on `schema_enforcement_failed` too. A plain text answer that was truncated needs no special branch, because the runner just returns it.